The preserved thinking rules on the Claude API cover two situations in which a thinking block can be dropped: after a switch to a different model, and after an edit to the conversation history. These drops come in addition to default stripping, where a model such as Claude Haiku 4.5 keeps only the turn in progress. A dropped block makes cached messages miss from that block on.